Seeing "Google" in the project brief, a contractor building a PHP seed-catalog search reached for the class with `GoogleCloud` in its name. The brief's fine print says that the client company uses the Google managed version of Claude on Google Cloud.

That makes the first pick wrong. Claude Models on Google Cloud comes in two offerings, and the Anthropic PHP SDK has a separate class for each. The Google managed offering uses `Anthropic\Vertex\Client`, created with the static constructor `::fromEnvironment()`:

```php
$client = \Anthropic\Vertex\Client::fromEnvironment();
```

`Anthropic\GoogleCloud\Client` serves the Anthropic managed offering instead. That class is in beta, requires `google/auth` as a soft dependency, and takes a workspace ID. For the seed catalog, the contractor switches to the `Vertex` namespace.